**Empty list or listed sandbox: settling whether a volume remains**

Nothing listed means that the volume is already gone, and a listed sandbox means that there is still something to clean up. That is how to read this query in self-hosted Claude Managed Agents on GKE (other clusters use `sandboxclaims`):

```bash
kubectl -n cma get sandboxes -l anthropic.com/session-id=<session-id>
```

Use it when a deleted session has failed to appear in two log searches run 5 minutes apart. The search looks for lines written every 5 minutes about apparently deleted sessions that hold a volume, with the ID following `session_id`, in the dispatcher's log:

```bash
kubectl -n cma logs deployment/cma-dispatcher --since=6m \
  | grep "could not check the claim's session" | grep "403 Forbidden"
```